A short brief is the starting point for a full Facebook and Instagram campaign plan: an objective and optimisation event, a budget and bid strategy, ad sets with audiences and placements, and the ads themselves with their copy. Within Meta Ads Skills by PaidSync.ai on the Claude marketplace, the skill that turns the brief into that plan is called `meta-campaign-build`.